**Q: We're about to try the full onboarding flow in the TRES Finance plugin for Claude Code. I figure the onboarding skill can't run by itself and needs a connection to TRES plus the other skills. Correct?**

That's right. The tres-onboarding skill declares its requirements in the frontmatter of its SKILL.md:

```
compatibility: "Requires TRES Finance MCP connector and all sub-skills listed below"
```

You need the TRES Finance MCP connector, and you need every sub-skill that the onboarding invokes, such as tres-wallets-upload for step 1 and tres-data-collection-commit for step 2. The onboarding skill has no low-level logic of its own and hands each of its 8 steps to a dedicated sub-skill.